# Design note: Claude Code on Linux machines managed with apt, dnf, or apk

## Verifying what gets installed

Linux builds of Claude Code carry no per-binary code signature. Installing through apt, dnf, or apk hands the check to the package manager, which validates signatures on its own with the repository signing key. Machines that use the native installer or pull directly from the `claude-code-releases` bucket need a different check: verifying the GPG signature on the release's `manifest.json`, the file of SHA256 checksums, and comparing the binary with it. Manifest signatures exist for releases from `2.1.89` onward.

## Retiring the package

Uninstalling has two parts, the package and the repository configuration.

With apt, the leftovers are a list file and a keyring file:

```bash
sudo apt remove claude-code
sudo rm /etc/apt/sources.list.d/claude-code.list /etc/apt/keyrings/claude-code.asc
```

With dnf, a single `.repo` file is deleted:

```bash
sudo dnf remove claude-code
sudo rm /etc/yum.repos.d/claude-code.repo
```

With apk, `sed` strips the repository line from `/etc/apk/repositories`, and the public key is removed separately:

```sh
apk del claude-code
sed -i '\|downloads.claude.ai/claude-code/apk|d' /etc/apk/repositories
rm /etc/apk/keys/claude-code.rsa.pub
```

## Clearing user and project data

Settings and cached data are a separate cleanup. Treat it as a deliberate choice, because it destroys all settings, allowed tools, MCP server configurations, and session history. The commands are the same on macOS and WSL.

```bash
# User settings and state
rm -rf ~/.claude
rm ~/.claude.json

# Project-specific settings, run from the project directory
rm -rf .claude
rm -f .mcp.json
```

A VS Code extension, JetBrains plugin, or Desktop app that is still installed recreates `~/.claude/` when it next runs, so uninstall those first.